**The stopping condition, checked every round**

The stopping condition is agreed in the plan before a `/claude-api hillclimb` loop starts, and each round ends by checking it. The budget that goes with it serves as a guide and is not a wall. As the run on a Claude-powered app approaches the budget, two signs argue for continuing: the score is still climbing, or an obvious idea hasn't been tried. Either one is reported to the user with an offer to extend, in place of stopping cold.